**Q: Each agent in my Claude Managed Agents workflow run gets a separate thread. So a file that agent A saves is invisible to agent B, correct?**

That's not the case. Threads are separate, but files are shared. In a workflow run (beta), which is one execution of a program that runs many agents, every agent works in its own session thread on a prompt the program wrote. All of the run's agents nonetheless work with the same files, in the session's sandbox. A file that agent A saves there is therefore among the files that agent B works with. Files are one of two ways work moves between agents: each agent also returns a result to the workflow program, which can pass that result on to another agent.